**When Claude Desktop resumes remote work and when it waits**

If Claude Desktop knows that a Linux SSH host's unattended time limit (version 6.6395.0 or later) ended Claude's work, it leaves the next step to the user. Otherwise, while connected to the host, the app can pick the work back up by itself with nobody present, under the permission mode of that Claude Code session. This continuing of interrupted turns is one way new work starts on a host with no one at the device.